**`Promise.race` for an MCP App election key (TypeScript)**

`Promise.race` drives the delayed-key fallback in Claude's MCP App supersession election, where older widget copies disable themselves over a `BroadcastChannel`. The `toolresult` listener on `app` (an `App` from `@modelcontextprotocol/ext-apps`) resolves `serverKeyReady` when `createdAt` is finite. The race waits up to 1000 ms. Place it after the `announce()` definition so the channel is initialized before `announce()` broadcasts the key.

```ts
type CartResult = { items?: string[]; createdAt?: number; seq?: number };

let resolveServerKey!: (k: { orderKey: number; seq?: number }) => void;
const serverKeyReady = new Promise<{ orderKey: number; seq?: number }>(
  (r) => (resolveServerKey = r),
);

app.addEventListener("toolresult", (params) => {
  const sc = params.structuredContent as CartResult | undefined;
  if (sc?.items) items = sc.items;
  if (sc && Number.isFinite(sc.createdAt)) {
    resolveServerKey({ orderKey: sc.createdAt!, seq: sc.seq });
  }
});

// After the announce() definition:
const serverKey = await Promise.race([
  serverKeyReady,
  new Promise<null>((r) => setTimeout(() => r(null), 1000)),
]);
orderKey = serverKey?.orderKey ?? Date.now();
seq = serverKey?.seq;
keyFinalized = true;
announce();
```